An administrator looks after a self-hosted environment for Claude Code on the web, where sessions run on her organization's own runners. Colleagues sometimes message her that a session "just sits there", and she used to log in to machines one by one to guess why.

The environment's admin details now flag two such situations. Claude Code 2.1.348 (December 15, 2026) improved a self-hosted environment's admin details in Claude Code on the web so that they point out:

- sessions queued with no runner connected
- sessions waiting to retry after a failed start

When a complaint arrives, she opens the admin details for that environment first. A session queued with no runner tells her to get a runner connected, while one waiting to retry tells her that a start was attempted and failed.